Last month a landscaping contractor named Tobias handed over a stack of his old emails so that Claude could learn how he writes. Today he needs a note to a vendor, and he wonders whether he has to dig those emails out again.

With Anthropic's Small Business plugin he should not have to. The plugin's shared file `voice-profile.md` holds the owner's writing voice, and it gives Claude a direct instruction: "Read this file before writing on the owner's behalf." If a profile already exists in the file, Claude is told to use it and not to rebuild it.

The file gives two reasons. Rebuilding the profile on every run wastes the owner's time. It also causes the voice to drift between the plugin's skills, so that an email reply and a vendor note stop sounding like one person, and the file says owners notice that immediately.